**I write prompts for agent-style products, so I'm curious: what made Cove's prompt hard for a model to handle?**

Andy Szybalski, co-founder and design lead of the visual AI workspace Cove, said the prompt is complex because of the many commands the team wants the large language model (LLM) to access for manipulating the workspace. His examples were creating cards, editing text and adding columns to tables. He also described two opposing demands inside the same prompt: "We need to be very prescriptive about syntax in some places while requiring extreme creativity in others. Finding a model that excels at both was crucial." Cove selected Claude after evaluating various LLMs.